**An unfamiliar key hash turned up on an Access Transparency checkpoint. The keys endpoint lists it, but Anthropic's fingerprint table doesn't. Which one wins?**

The table does. For the Access Transparency transparency log (beta), a signing key that is absent from Anthropic's published key fingerprints table is not legitimate, whatever `GET /v1/compliance/transparency_log/keys` returns. The table is published in Anthropic's documentation, outside the API, where the serving path cannot alter it, so an entry in `log_keys` is not enough reason to trust a key.

If the checkpoint, the signed statement that commits to your log's entries, fails the signature check, treat that as a verification failure. Report it to your Anthropic account representative or to Anthropic support at https://support.claude.com.